Choosing how to receive Zoom events turns on two questions. Does the use case need persistent low-latency delivery? If not, webhooks may be the simpler option to operate. Can the developer take ownership of monitoring the connection lifecycle and of reconnect behavior? That is the condition for picking WebSockets. The partner-built Zoom plugin for Claude, in anthropics/knowledge-work-plugins, gives this advice in step 8 of its "WebSockets 5-Minute Preflight Runbook", titled "WebSockets vs Webhooks Guardrail".